# Three version moves, three stopping points

The code-modernization plugin for Claude Code was tried during development on several upgrades within one technology, which it calls uplifts. The three below, as the plugin's README reports them, got different distances.

| Codebase | Move | How far the run got |
| --- | --- | --- |
| Eclipse Jetty | Java 8 to 17 | Pilot on `jetty-util` tested on both versions |
| Spring PetClinic (7 services) | Spring Boot 2.6 to 3.3 | Halted at the plan gate |
| beets (about 19,000 lines) | Python 2 to 3 | No tests runnable; no pass claimed |

**Jetty went furthest.** Its 946 tests agreed across Java 8 and 17. Adding 50 tests for the 25 of 56 critical rules that lacked any brought the total to 996, again with no differences. Building and running both versions revealed six changes missed by reading alone, such as a direct buffer reported as memory-mapped on 17, a bundle plugin reporting SUCCESS over an invalid manifest, and a build on JDK 13 to 16 that would have shipped Java 8-labelled classes that crash on Java 8.

**PetClinic was stopped by its own plan.** The delta catalog, meaning the list of breaking changes the code is exposed to, named 59 `javax` imports in 10 files, a monitoring endpoint dropped by Boot 3, a Hibernate 6 identifier check that proved safe, and a request whose answer changed from 200 on 2.6 to 400 on 3.3, confirmed by running both. Because the approved plan put a different service first, the command enforced it and the pilot ended there.

**beets was stopped by the machine.** With only 3 files failing to compile on Python 3, it qualified as an uplift and not a rewrite. No existing test could yet run on Python 3, and the test machine's package index refused the packages required, which the plugin reported.